A tooling technician changes a cutter's number of flutes in a script, sees no error, and later finds the old value still in place. When he finally gets it to stick, the feed rates he entered earlier have vanished.

According to the CAD adapter reference of the Claude for Manufacturing plugin, both results are known behavior of the Fusion connector. Setting flute count through operation parameters fails silently. It has to be set through `op.tool`, and doing that resets the feeds. The reference therefore fixes the order: set the tool first, set the feeds last, and read both back. Because the connector discards return values, the read-back values are printed with `print()`, and an inspection call like this runs with `readOnly: true`.